```text
"thinking.type.disabled" is not supported for this model. Thinking defaults to adaptive mode when not specified; use "thinking.type.enabled" with "budget_tokens" for extended thinking.
```

Claude Mythos Preview returns this message, as a 400 `invalid_request_error` from the Claude API, when a request tries to turn thinking off with the `"disabled"` type. The cause is that Claude Mythos Preview always thinks. To get past the error, leave `thinking` out of the request and lower the effort level in `output_config.effort`.